**The `aia-generation` skill**

`aia-generation` is a skill in the ai-governance-legal plugin, which lives in Anthropic's GitHub repository anthropics/claude-for-legal. It runs an AI impact assessment (AIA) of an AI system or use case. The work has five parts: a structured intake, a risk analysis, a regulatory classification for each regime in scope, a policy consistency diff, and a recommendation with conditions. Like every output of the plugin, the result is a draft for attorney review and not a legal conclusion.